After a day of client visits, Marcus, an insurance broker, opened the app to find that the work he had handed off had barely moved. It had paused early on, waiting for him to say yes to a minor step he would always approve.

A standing rule in Claude Duet, a proactive agent, addresses this. Marcus sets one by telling Claude Duet once which steps it can take on its own, so the work doesn't sit waiting on a simple yes. The rule has a limit: Claude Duet is still designed to check in before taking high-risk actions. Marcus should start with steps that are easy to undo, review how Claude Duet handles them, and add more rules as he reviews its work.